Priyanka, a site reliability engineer, told Claude Code to fetch its model list from the company's LLM gateway, the proxy between Claude Code and the model provider. The `/model` picker looks unchanged, and she can't tell whether Claude Code asked the gateway at all.

The debug log answers that. With `CLAUDE_CODE_ENABLE_GATEWAY_MODEL_DISCOVERY=1` set, she starts a session like this:

```bash
claude --debug
```

She then opens `~/.claude/debug/<session-id>.txt` and looks for lines marked `[gatewayDiscovery]`. The first time gateway model discovery succeeds, Claude Code logs how many models it cached. After that it logs again only when the gateway's list changes, so the absence of a new count on a later run can simply mean the list is the same. Failures show up in the same log: a `404`, a timeout, or a redirect appears there too.